**Why might the Claude Batch API reject a new batch, and what does it store?**

*A colleague says `/v1/messages/batches` can refuse new batches depending on an organization's data settings. Why would it?*

Your colleague is right. For some organizations, the Batch API refuses new batches under Enterprise Frontier Safeguards zero data retention (EFS ZDR, in beta) or when Anthropic Human Review is off.

Separately, batch processing needs asynchronous storage, and the data is retained for 29 days. That requirement makes it ineligible for Legacy ZDR, EFS ZDR and HIPAA readiness. An accepted batch doesn't prove coverage: its data falls outside a ZDR arrangement and follows the 29-day policy. With HIPAA readiness enabled, don't put protected health information (PHI) in a batch, and don't rely on the API to stop you.